# Design note: a Claude Tag auto-join row does two jobs

The **Auto-join channels** table in Claude Tag's Slack settings lists channel name patterns, one per row. A row can do two separate things: make Claude join matching channels, and attach bundles in them. Bundles belong to the Claude organization and hold credentials.

**Joining and attaching are independent.** Claude joins matching channels whether or not the row carries bundles. Bundles on a row attach in every matching channel Claude is in. The labels in the table follow from this split:

| Row state | Joins new matching channels | Attaches bundles |
| - | - | - |
| Pattern with bundles | Yes | Yes |
| **Auto-join only** | Yes | No, the row has none |
| **Not auto-joined** | No | Yes, in matching channels Claude is already in |

**Not auto-joined** marks a pattern that the auto-join list no longer carries while bundles are still attached to it. The attachment lasts until someone removes the bundles from the row.

**Rows have two origins.** **Add pattern** creates one directly in the table. A channel rule created with **Add a channel rule…** on the **Channels** tab appears as a row too, so the table can list patterns that nobody entered there.

**Removal affects both jobs.** Deleting a pattern row also detaches the row's bundles. With them goes the environment that the pattern's rule sets, meaning the setup script, environment variables and network access level that a session runs with.

**Editing is limited.** Only an Owner of the Claude organization can change the patterns or the bundles on a row.